**What does "promptable" mean for EFS?**

In Anthropic's Enterprise Frontier Safeguards (EFS), an offering is promptable when its end users can send open-ended prompts and get open-ended output back. Anthropic provides a test, "Promptable and non-promptable offerings," for answering that question about your product.

The label matters when you serve Claude to your own customers under EFS (in beta), because it affects which of those customers must be eligible. If you hold the key and the bucket that stores safety data, a promptable offering requires every EFS customer to be eligible. A non-promptable one has no eligibility check on Claude Platform; on a cloud platform, ask your account team first.